**Q: First time with the Zoom Cobrowse SDK, so bear with me. I think my SDK Key and my JWT token go in as two separate config options, both strings. Have I got that right?**

You have. In the Cobrowse SDK API reference that ships with the partner-built Zoom plugin in Anthropic's knowledge-work-plugins repository, the two values have their own entries in the config table. `sdkKey` is a string described as "Your SDK Key", and `token` is a string described as "JWT token".

Both belong to the config object that is handed to the constructor when the SDK is initialized:

```javascript
const cobrowse = new ZoomCobrowse(config);
```

Put the SDK Key in `sdkKey` and the JWT in `token`.